A developer at a travel agency wonders whether she must opt in to an experimental feature by hand before Terraform can read a Slack workspace's Claude settings. With the Anthropic Terraform provider's `anthropic_beta_claude_tag_slack_workspace` data source, she does not have to supply that header value: the data source always sends `experimental-claude-tag-2026-10-21` in the `anthropic-beta` header.

The optional `betas` argument, a list of strings, is for further values. Whatever she lists there is sent in addition to `experimental-claude-tag-2026-10-21` and in addition to the `betas` set on the provider itself. The header is thus built from the always-sent value, the provider's `betas` and the data source's `betas`. If she has nothing more to send, she leaves the argument out.